A postdoc has a folder of mixed exports from a shared lab: spreadsheets from well-known machines, a text file from an obscure one, and a report that exists only as a PDF. He wonders how a single converter could decide what to do with each.

The instrument-data-to-allotrope skill in Anthropic's bio-research plugin, which turns instrument files into Allotrope Simple Model (ASM) format, follows a three-tier detection and parsing strategy. Tier 1 is native parsing with the allotropy library; it is preferred and always tried first. Tier 2 is a flexible fallback parser, used only if allotropy doesn't support the instrument. Tier 3 is PDF extraction, meant for PDF-only files.

The order matters because the Tier 2 fallback produces a simplified ASM structure without full traceability. His obscure text file would go to Tier 2 only if allotropy turned out not to support that instrument.